**Q: Any Cowork rollout tips from a big company that has tried it?**

Thomson Reuters CTO Joel Hron, whose company was piloting Cowork, Anthropic's product that lets Claude complete tasks autonomously, offered large enterprises four lessons in an interview with Anthropic:

1. Start with a focused group of capable early adopters, and let them pressure-test real workflows.
2. Pick meaningful use cases, because "trust builds when the system proves itself on consequential tasks."
3. Treat governance as an enabler, with clear guardrails, approved connectors and explicit expectations around human validation.
4. Measure value beyond time savings, since some important gains come from higher-quality work and newly practical workflows.